Finance wants a cost forecast for a factory maintenance-log assistant that will run on Claude in Microsoft Foundry. The developer has token estimates and has been hunting for a separate Azure token rate to multiply them by.

The standard rates are the right ones. Anthropic rates Foundry token usage in USD at its standard per-model, per-feature rates, the same as the model pricing table, then applies any negotiated discount. The result is converted at $0.01 USD each into Claude Consumption Units (CCUs), the marketplace invoicing unit, and Anthropic reports the CCU quantity to the Azure Marketplace hourly.

The forecast follows the same order: price the tokens, subtract the discount, multiply dollars by 100. A month estimated at $640 after discount corresponds to 64,000 CCU. Billing runs through the Azure Marketplace, and the Azure bill shows one CCU line item.